**Our company is deciding how people should sign in to the Claude add-ins for Office. What actually changes about where the traffic goes?**

With a Claude account sign-in, the add-ins connect directly to Anthropic, unless the user signs in to an organization that manages them from the Enterprise Admin Console. With a third-party platform (Amazon Bedrock, Google Cloud Vertex AI, Microsoft Foundry, or an LLM gateway), inference requests go to your organization's infrastructure, and your IT team controls how that traffic is routed and logged.

The choice affects features too: some work differently through third-party platforms and others are unavailable. Those third-party differences also apply to members of an organization that manages the add-in from the Enterprise Admin Console.